**Q: Syntax for the knowledge base article command in Anthropic's customer-support plugin?**

Type `/kb-article` followed by a resolved issue, a ticket reference, or a description of the topic:

```
/kb-article <resolved issue, ticket reference, or topic description>
```

The argument is ordinary text. To turn a frequently asked question into an article, for example:

```
/kb-article Common question: how to set up webhook notifications
```

A ticket number with a short summary also works:

```
/kb-article Ticket #4521 — customer couldn't export data over 10k rows
```

The skill is part of the customer-support plugin in Anthropic's anthropics/knowledge-work-plugins repository on GitHub, and it drafts a publish-ready knowledge base article from whichever kind of input you give it.